# Client View and Component View Compared for Breakout Rooms

Zoom's Meeting SDK for web offers two view types, and the partner-built Zoom plugin in Anthropic's knowledge-work-plugins repository treats them separately where breakout rooms are concerned. The comparison below draws on the plugin's reference on breakout rooms in Component View.

| | Client View | Component View |
|---|---|---|
| Identifier | `ZoomMtg` | `ZoomMtgEmbedded` |
| File the reference points to | `meeting-sdk/web/client-view/SKILL.md` | `meeting-sdk/web/component-view/SKILL.md` |
| What that file is cited for | Client View examples, which often show breakout room API methods on `ZoomMtg` | The feature support table and the Component View reference |

A developer working with `ZoomMtgEmbedded` may come across a Client View example that shows a breakout room method on `ZoomMtg`, since the reference notes that such examples often show these methods. The example is evidence about Client View. The reference warns "don't assume parity", where parity means the two views exposing the same APIs, and it asks for confirmation that the needed API exists for the particular view being used. A method seen on `ZoomMtg` therefore still has to be checked before anyone relies on it in Component View.

The reference lists a third file that sits outside either view's folder. `meeting-sdk/references/breakout-rooms.md` holds cross-platform notes on breakout rooms. Of the three files, one is cited for Component View, one for Client View, and one for notes that span platforms.